**Should a slow-looking connection be redone?**

An hour before a planning meeting, the tech lead of a museum audio-guide company checks whether their Azure subscription is now connected to Anthropic. The label beside it still looks unfinished, and she wonders whether the attempt failed.

The status on the **Linked accounts** page of the Verification Portal, where cloud accounts are linked, answers that. **In progress** means the account is already linked and Anthropic is still sharing the organization's existing user profiles with it, so she only has to wait.

**Taking longer than expected** also means the account is linked. The difference is that the sharing of existing user profiles has stalled. If that status doesn't clear, she should contact her account team or Anthropic support. She can report in her meeting that the link exists under either status, whether the account is on Azure, AWS, or Google Cloud.